**Postmortem: a release test blocked at sign-in**

*Context.* Our Sign in with Claude app (a beta feature) was still in testing, the state in which only people on its **Test users** list in the Claude Console can sign in.

*What happened.* A QA engineer, Priya, could not complete sign-in. Claude showed her a message that the app was in testing. When she went back to our app, it received `access_denied`, and our error page described that as a server fault.

*First suspicion.* The list held `Priya@example.com`, with a capital letter, so we assumed that capitalization was the cause. It was not: the comparison disregards letter case.

*Actual cause.* Her Claude account was registered as `priya+qa@example.com`. Apart from case, a listed address has to be exactly the account's address, and the `+qa` form counts as a different address. She was therefore not on the list at all.

*Fix.* We replaced the entry with her account's address and clicked **Save changes**. A second engineer also needed access, but the list was at its limit of 10 people, so we removed a former tester to make room.

*Secondary finding.* We had assumed that removal ended the former tester's access at once. We can't count on that, because tokens that our app holds for a removed person might work until they expire.

*Actions.*

1. Ask each tester for the exact email address on their Claude account before adding them.
2. Give `access_denied` its own message during testing, and mention the tester list in it.
3. Check how many of the 10 places are in use before each test cycle.
4. Stop treating removal from the list as an immediate token cutoff.